Treating whatever comes after the last tool call as a finished answer is a mistake in a Claude API agent. Picture a reporting tool loop that has just exited: the last response might be the completed report, but Claude might also have stopped on other grounds, with a value such as `"max_tokens"` or `"refusal"`. The application should tell these outcomes apart and deal with the ones that are not a final answer. The field to inspect is `stop_reason`, since any value besides `"tool_use"` ends the loop.